**Seeing where a link goes before clicking it in Claude Code**

Hovering over a link in fullscreen reveals its address, unless Claude Code is running on a third-party provider. In Ghostty, kitty and foot, the mouse cursor also changes shape over buttons and links, under the same conditions of fullscreen and no third-party provider. These two mouse cues arrived in version 2.1.353 (December 18, 2026) as link tooltips and a hand pointer.